A designer opens a request that should take twenty minutes and finds no link to the file she needs, so the ticket bounces back to the requester. Joe Tustin at Cyera saw this pattern with the design team: people were not attaching their Figma files, and a ticket meant to be easy had gone back and forth four times over a missing URL. Tustin, Cyera's Principal Technologist for Applied AI, said he is pushing hard for tickets to have no errors when they are submitted. As he described in a Q&A about Cyera's use of Claude, the company now uses gatekeeper agents, which check a ticket for errors before it is allowed to go into Asana.